**A video player's full-screen button may not work in Claude**

If your MCP App shows video, whether directly in its view or inside a website that the view embeds in an `<iframe>`, design it so that watching doesn't require the player's full-screen button. That control isn't dependable in Claude. The underlying reason is the browser method `Element.requestFullscreen()`, which developers should expect to fail both in MCP App views and in the sites embedded within them.